# Design note: a tool result builder for the Claude Messages API

**Goal.** One component turns the output of any of our tools into a `tool_result` block, the content block that answers a tool call in `POST /v1/messages`.

**Envelope.** Each result needs a `tool_use_id` matching `^[a-zA-Z0-9_-]+$`. The `content` and `cache_control` fields are optional, so the builder lets a caller omit them. Simple output is emitted as a string. Everything else becomes an array, and the builder permits the six block types the API lists: text, image, `search_result`, document, `tool_reference` and `browser_state`.

**Search output.** Each hit maps to a `search_result` block with a `source` string, a `title` string and `content`, which is an array of text blocks. Callers may add `cache_control` or a `citations` configuration.

```json
{
  "type": "tool_result",
  "tool_use_id": "call_12",
  "content": [
    {
      "type": "search_result",
      "source": "handbook/travel",
      "title": "Travel booking",
      "content": [{"type": "text", "text": "Book trains through the travel desk."}]
    }
  ]
}
```

**Tool references.** A `tool_reference` block holds a `tool_name` and optional `cache_control`. The builder validates the name against `^[a-zA-Z0-9_-]{1,256}$`, which limits it to 256 characters and rules out an empty name.

**Browser state.** A `browser_state` block describes the caller's browser after a browser toolset member call: all open tabs, the active tab, and side effects such as opened tabs and download state changes. The builder enforces two rules. It refuses a second such block in one result, and it refuses the block on error results or on results for any other kind of tool call. The builder does no text formatting for this block, since the server renders the text the model reads and the raw fields are never shown to the model.